Omar uses Claude Code in VS Code on a workstation where `CLAUDE_CODE_DISABLE_NONESSENTIAL_TRAFFIC` is set. He usually speaks his prompts aloud, but after an update that option stopped being available. Later, partway through a chat, a cloud session he tried to open was refused.

Both symptoms trace to Claude Code 2.1.336, released December 3, 2026. In VS Code, it changed voice dictation to be unavailable while `CLAUDE_CODE_DISABLE_NONESSENTIAL_TRAFFIC` is set. As long as the variable stays set, Omar has to type his prompts there.

The release also changed cloud sessions in VS Code: with that variable set, they can be refused once a chat has started. A refusal is possible rather than certain. When it happens, Omar can open the cloud session on claude.ai/code instead.